Some jobs come up again and again across different coding tasks, such as checking that the app runs the way it should. Claude Code can hand that kind of repeated job to a helper with a narrow scope, a separate context window and limits on its tools. The helper operates within one session and is not another full Claude Code instance. Claude Code calls it a subagent.